The `enforcement_status` field on a Claude API user profile condenses the profile's open enforcement actions into one value. It reads `banned` while a ban is open. It reads `restricted` while some action other than a ban is open, and `unrestricted` when nothing is open. If a value outside these three appears, your code should handle it as `restricted`. Responses omit the field when the request's `anthropic-beta` header has `user-profiles-2026-09-04` or an earlier user profiles beta.